**Q: What exactly triggers Claude's client-side fallback? Only some refusal categories? Only streaming calls? Failed requests too?**

**A:** One signal triggers it: `stop_reason: "refusal"`. The category of the refusal doesn't matter, because the client-side refusal fallback middleware (beta) retries on all of them.

Streaming isn't required either. The middleware handles Create a Message calls with or without streaming, provided you make them through the SDK's beta namespace. Every other call passes through untouched, including a message created outside that namespace.

Failed requests don't count. If the first request returns an error, the error comes back to your code as usual and no fallback model is tried.